# Choosing an authentication method for the Claude Code Base Action

The Claude Code Base Action (`anthropics/claude-code-base-action@beta`) runs Claude Code inside GitHub Actions workflows. Its inputs offer three routes for authentication, and none of these inputs is marked as required.

**If the workflow calls the Anthropic API with a stored credential,** set `anthropic_api_key` to an Anthropic API key. A Claude Code OAuth token, passed as `claude_code_oauth_token`, is the alternative to an API key.

**If the workflow should avoid a static key or token,** use workload identity federation. The action fetches the workflow's GitHub OIDC token, and the Claude Code CLI exchanges it for a short-lived access token. Five inputs configure this route:

| Input | What it holds |
| --- | --- |
| `anthropic_federation_rule_id` | The federation rule ID (`fdrl_...`), which requires the `id-token: write` permission |
| `anthropic_organization_id` | The Anthropic organization UUID |
| `anthropic_service_account_id` | The service account (`svac_...`) that the federated token acts as |
| `anthropic_workspace_id` | The workspace ID (`wrkspc_...`) |
| `anthropic_oidc_audience` | The audience for the GitHub OIDC token request |

Leave `anthropic_api_key` and `claude_code_oauth_token` unset alongside these inputs, because a static credential takes precedence and federation will not be used.

**If the workflow goes through a cloud provider,** turn on the matching switch. `use_bedrock` selects Amazon Bedrock, `use_vertex` selects Google Vertex AI, and `use_foundry` selects Microsoft Foundry. All three use OIDC authentication, and each defaults to `'false'`.